**Q: We have dozens of GitLab projects and spin up new ones all the time. Do I really have to add Claude's account to every single one?**

You don't. The GitLab account you created for Claude Tag gets access through membership, and that membership can be granted on a group or on an individual project. Adding the account at the group level is usually simpler than going project by project. It also handles your second problem: when someone creates a new project in that group, Claude can reach it without another grant. Project-level membership remains an option for the specific projects Claude should work in.